Moderation planning, aggregate performance, conversations, polls, community calendars, hashtags, alt text, content warnings, visibility, instance rules, threads and organic fediverse posts are the areas that one Claude marketplace plugin claims in its own listing. That plugin is Mastodon Posts Skills - Automations.app, a set of 12 Mastodon Agent Skills made by Automations.app.